**How to report usage for specific API keys and workspaces (legacy Usage and Cost API, cURL)**

These steps apply to Claude Console organizations that call `/v1/organizations/usage_report/messages`, the usage endpoint of the legacy Usage and Cost API, with Admin API credentials. For a new integration, the beta Usage and Cost Analytics API is the recommended choice.

1. **Collect the IDs.** The List API Keys endpoint returns your organization's API key IDs. Workspace IDs come from the List Workspaces endpoint, and the Claude Console shows them too.
2. **Add one parameter per ID.** Write `api_key_ids[]=` again for every key and `workspace_ids[]=` again for every workspace.
3. **Choose the interval.** `bucket_width=1d` sums usage per day. Daily buckets default to 7 and cannot exceed 31. For comparison, `1h` has a default of 24 and a cap of 168, and `1m` has a default of 60 and a cap of 1,440.
4. **Send the request.**

```bash
curl "https://api.anthropic.com/v1/organizations/usage_report/messages?\
starting_at=2025-01-01T00:00:00Z&\
ending_at=2025-01-08T00:00:00Z&\
api_key_ids[]=apikey_01Rj2N8SVvo6BePZj99NhmiT&\
api_key_ids[]=apikey_01ABC123DEF456GHI789JKL&\
workspace_ids[]=wrkspc_01JwQvzr7rXLA5AGx3HKfFUJ&\
workspace_ids[]=wrkspc_01XYZ789ABC123DEF456MNO&\
bucket_width=1d" \
  -H "anthropic-version: 2026-10-21" \
  -H "x-api-key: $ANTHROPIC_ADMIN_KEY"
```

5. **Split the result if needed.** Appending `group_by[]=model` separates each day's usage by model.

API key and workspace are two of seven dimensions that the endpoint can filter on and group by. The other five are model, service tier, context window, data residency and speed.